**Q: New admin here. We connect the Claude Office add-ins straight to our cloud with no gateway, and users get "Model unavailable". Where do I look?**

That error, like "No Claude model", means the Claude for M365 add-in found no Claude models when it connected. The check depends on your direct connection path:

- **Bedrock direct or Vertex AI direct:** confirm that at least one Claude model, Claude Sonnet 4.5 or later, is enabled in your account and region.
- **Foundry direct:** confirm that at least one Claude model is deployed in the Microsoft Foundry resource's Model catalog under its default deployment name, such as `claude-opus-4-8`. Custom deployment names don't meet the requirement.

Clearing this error only gets users connected. Claude for Outlook also needs Claude Opus 4.7 or later, or Claude Sonnet 5 or later.